How does the session tool runner in Claude Managed Agents learn which custom tools it may execute on the client? Go code hands it a slice, and every entry is named exactly as the agent names that tool. The entries are created with `toolrunner.NewBetaToolFromJSONSchema`, the slice type is `[]anthropic.BetaTool`, and the place it goes is the `Tools` field of `anthropic.SessionToolRunnerOptions`. `runTests` below is one such entry.

```go
runner := client.Beta.Sessions.Events.NewToolRunner(ctx, session.ID, anthropic.SessionToolRunnerOptions{
    Tools: []anthropic.BetaTool{runTests},
})
defer runner.Close()
```